Claude for Manufacturing's root-cause-capa skill requires every pattern check to be calculated in code. Its instructions are to compute the control limits, compute the group comparisons and run the run rules, and only then have Claude say in plain language what came out. The skill denies that this is a matter of style. It argues that a quality manager has their own control chart and will first test a claim that a process "was drifting". An assertion made from looking at a data file, with no arithmetic to show, is in its view the fastest available way to lose that manager's trust.